The scope table is one of three pieces of the plan approved before hill-climbing a Claude-powered app on an eval, that is, changing the app repeatedly and rerunning a fixed eval to move a metric. It has exactly two columns, headed "will change" and "won't touch." The app owner should be able to glance at the table and know precisely which files and knobs the loop is allowed to modify.